Raw and streaming responses share one pair of classes in version 1.x of the `anthropic` Python SDK. The pair is `APIResponse` for sync clients and `AsyncAPIResponse` for async clients, and `.with_streaming_response` was already built on it. Under 0.x, raw responses were the exception: whichever client made the call, the result was a `LegacyAPIResponse`. The accessor whose return type changed in the 0.x to 1.x upgrade is `.with_raw_response`.